A developer named Mei wrote a small script that labels Slack disconnections for her operations dashboard. It treats any id starting with the letter E as a whole Grid organization, and one old workspace now shows up in the wrong column.

The shortcut is the bug. In the Claude Compliance API feed (`GET /v1/compliance/activities`), the `slack_workspace_claim_revoked` activity records a disconnection from Claude in Slack. Its `slack_team_id` holds a Slack team id when `scope` is `workspace`, and an Enterprise Grid org id when `scope` is `enterprise_grid`. Legacy workspaces exist with E-prefixed team ids, so the prefix must never decide which kind it is. Mei's Python should read `scope`:

```python
def id_kind(activity):
    scope = activity.get("scope")
    if scope == "workspace":
        return "Slack team id"
    if scope == "enterprise_grid":
        return "Enterprise Grid org id"
    return "scope not given"
```

The last branch is there because `scope` is optional and can be null.